**Pre-upgrade checklist: changing the Claude model in a Ruby codebase**

Before the `model:` value in a Ruby SDK `client.messages.create` call changes, search the code for the `thinking` parameter, which controls extended thinking, and work through these items.

1. **Find every `budget_tokens`.** The parameter has been removed on Fable / Mythos 5/5.1/5.2, Opus 4.7 and later, and Sonnet 5 and later, and sending it there produces a 400. Opus 4.6 and Sonnet 4.6 treat it as deprecated. For Fable / Mythos 5/5.1/5.2, Opus 4.6+ and Sonnet 4.6+, replace the budget with adaptive thinking:

   ```ruby
   thinking: { type: "adaptive" }
   ```

2. **Find calls with no `thinking:` at all.** Such a call did no thinking on Claude Opus 4.7 or Opus 4.8. Pointed at Claude Opus 5, the identical call thinks adaptively, exactly as if `{ type: "adaptive" }` had been sent.

3. **If the target is Claude Opus 5, check each `{ type: "disabled" }` against its effort.** Effort is the `output_config.effort` setting. Opus 5 accepts `disabled` at `high` or below and answers with a 400 when effort is `xhigh` or `max`.

4. **If the target is Claude Opus 5.5, Opus 5.6 or Sonnet 5.6, delete `{ type: "disabled" }`.** These three models always think. No effort level makes `disabled` valid, so each attempt ends in a 400, and a thinking budget meets the same error. Either omit `thinking` or send the equivalent `{ type: "adaptive" }`.

5. **Move depth control to effort.** Code that used `disabled` or a budget to limit reasoning should, on Opus 5.5, Opus 5.6 and Sonnet 5.6, set `output_config.effort` instead.